**Retesting workload authorization grants after a failure**

The test sequence for workload authorization grants, a beta feature of self-hosted Claude Managed Agents, has a fixed recovery procedure. When any step fails, fix the cause and wait 5 minutes. Then run every step again in order, not only the one that failed, and use new sessions. Agents should not rely on the grant until this is done.